"We got charged 535 tokens for a refusal," reads a ticket filed against a garden center's plant-toxicity assistant. The reporter attached this entry from a request that `claude-fable-5` declined and a backup model answered:

```json
{
  "type": "message",
  "model": "claude-fable-5",
  "input_tokens": 535,
  "output_tokens": 0,
  "cache_read_input_tokens": 0,
  "cache_creation_input_tokens": 0
}
```

The entry does not prove a charge. It comes from `usage.iterations`, the per-attempt record of server-side fallback, which retries refused requests on another model. A declined attempt reports its tokens there whether it was billed or not.

This attempt wrote nothing, and a decline before any output is billed only in the billed categories. To close the ticket, the developer reads `trigger.category` on the `fallback` block after the attempt. Server-side fallback is in beta, with the header `server-side-fallback-2026-07-01`, on the Claude API and Claude Models on Google Cloud (Anthropic managed).